A wedding videographer carefully plans which editing chores go to an AI system, yet accepts or rejects its suggestions on gut feeling. A colleague of his does the reverse. Neither has noticed the imbalance.

The lesson reflection for "The 4D Framework" in Claude Academy's AI Fluency for Creative Work course raises this very point. It asks which loop, in the learner's own collaboration, runs more deliberately and which mostly runs on instinct. The two loops come from the 4D Framework: the inner loop of Description and Discernment (describing, evaluating, refining) and the outer loop of Delegation and Diligence (deciding what to hand over and carrying responsibility for the released work). Answering it, the videographer would mark his handover decisions as deliberate and his evaluation of results as instinctive.